# De-duplicating and Ranking Events in the claude-for-legal Chronology Skill

The `/chronology` skill belongs to the litigation-legal plugin in Anthropic's claude-for-legal GitHub repository. It builds a timeline of a dispute from the documents in a matter. After dated events are extracted, two steps turn that raw list into a usable chronology.

Step 4 is de-duplication. One real event often leaves traces in several documents, and the skill tells Claude to merge those traces into a single entry that cites all of them. Its illustration is a meeting that sits on three calendars and produces a summary email: that is "one event with four sources," not four events.

Step 5 assigns significance, which is measured against the case theory. The yardstick is the pivot fact and the key facts, and where Claude reads them depends on the mode. In `--matter` mode they come from `matter.md`. In `--documents` mode they come from the `## Case theory` section of the configuration.

Each event then receives one of three tags:

- 🔴 **Key** marks an event that is part of the pivot fact, or a key fact for or against the client.
- 🟡 **Relevant** covers context, pattern evidence, or support for a secondary argument.
- ⚪ **Background** is useful for completeness but is not going in the brief.

The top tier only carries information if it is used sparingly. In the skill's words, "a chronology of 300 entries with 300 🔴 tags has no tags." Claude is therefore told to hold 🔴 for events that would genuinely move a factfinder, and to choose 🟡 whenever it is in doubt.